By the time a workflow run in Claude Managed Agents ends, the server has archived its threads, and archiving is what terminates them. Each of those threads emits the beta webhooks `session.thread_idled` and `session.thread_terminated`, along with an event marking its opening. That opening event, which is also sent when an additional agent starts work or the session's advisor is consulted, is `session.thread_created`.